A new domain is added to a Claude Tag bundle by posting to /v1/organizations/claude_tag/bundles/{bundle_id}/domains, which produces a `BetaClaudeTagBundleDomain` in the Anthropic Python SDK. That request is what `create(bundle_id, **params)` sends. Four more operations cover fetching, modifying, enumerating and removing domains, under the names `retrieve`, `update`, `list` and `delete`. All five methods are beta and sit on `client.beta.organization.claude_tag.bundles.domains`.

```python
# client: SDK client; params: request parameters
domains = client.beta.organization.claude_tag.bundles.domains
added = domains.create(bundle_id, **params)  # BetaClaudeTagBundleDomain
```